**`VERDICT` and `REVIEW-RUN-COMPLETE`**

These marker lines come from a completed run of `scheduled_review.py`, the Claude Cookbook's scheduled repository reviewer on the Python Claude Agent SDK, which then exits 0. `VERDICT: ok` or `VERDICT: concerns` reports the structured reply's verdict. Alert on concerns, and expect no verdict from a failed run. `REVIEW-RUN-COMPLETE: cold` or `REVIEW-RUN-COMPLETE: resumed` shows that the cycle closed. Also alert on any `REVIEW-RUN-EXIT` code other than 99, the code for a skipped overlapping run, and on a missing completion line that no 99 skip explains. Anchor every grep at the start of the line.